**Pull request: drop the sampling settings from our Claude client**

*What changes.* This PR deletes `temperature`, `top_p` and `top_k` from the function that builds Claude Messages API requests, along with the settings screen that exposed them.

*Why.* From API version `2026-10-21` onward, a request that sends any of the three fails with a 400 error on every model. Staying on an older version isn't a safe fallback: there, Claude 4.7 and later models and Claude Mythos Preview can also answer with a 400 error. The recommended approach is to omit the parameters and guide Claude through prompting, so the tone options on the old screen become wording in our prompts.

*Smoke test (Python SDK).* The new test sends a three-message conversation with only `model`, `max_tokens` and `messages`:

```python
message = anthropic.Anthropic().messages.create(
    model="claude-opus-5-6",
    max_tokens=1024,
    messages=[
        {"role": "user", "content": "Hello, Claude"},
        {"role": "assistant", "content": "Hello!"},
        {"role": "user", "content": "Can you describe LLMs to me?"},
    ],
)
print(message)
```

*Note for reviewers.* The `"Hello!"` turn is hard-coded on purpose. The API accepts earlier `assistant` messages that a developer wrote, so the test needs no preliminary call to obtain one.

Please keep the `user` message at the end if you extend the test. The final entry in `messages` is a special case: an `assistant` message there is a prefill, meaning text for Claude to continue. Only Claude 4.5 and earlier models that aren't retired on the platform accept a prefill, and `claude-opus-5-6` returns a 400 error for one.